Zero data retention (ZDR) does not cover session threads in Claude Managed Agents (beta), the threads in which each agent of a multiagent session works. Their status is not eligible, with one exception: self-hosted Managed Agents under Legacy ZDR. Sessions are stateful resources, and their transcripts persist until you delete them.